Where does the mail password go? A developer behind a language-tutoring app has filled in the host, sender, recipients and username for alert emails on her self-hosted Claude Managed Agents server, and is about to type the password on the next line of the settings file.

The password does not belong there. `mail.password` is an environment-only setting, supplied as `CMA_MAIL__PASSWORD` (two underscores before `PASSWORD`) in the server's environment. It pairs with `username` in the `mail` section, the name that the server uses to sign in to the SMTP server.

Her staging setup is different, since its SMTP server accepts mail without a sign-in. There she removes `username` from the `mail` settings and sets no password at all. The two values go together: with only one of them set, the server can't send email.